**How Google Cloud IAM governs memory stores on Claude Models on Google Cloud (Anthropic managed)**

Every API route on Claude Models on Google Cloud (Anthropic managed) is authorized by one permission from the `claude.googleapis.com` service. The memory store routes, which live under `/v1/memory_stores`, are divided among six permissions. `memoryStores.create` covers `POST /v1/memory_stores`, and `memoryStores.list` covers `GET /v1/memory_stores`. `memoryStores.archive` authorizes `POST /v1/memory_stores/{memory_store_id}/archive`, while `memoryStores.delete` authorizes `DELETE /v1/memory_stores/{memory_store_id}`. The remaining two, `memoryStores.get` and `memoryStores.update`, each span several routes. The predefined roles `roles/claude.user` and `roles/claude.admin` carry all six, and `roles/claude.viewer` carries `get` and `list` alone.

The memories inside a store and their version history have no permissions of their own. They are governed by the permissions of the store. Reading the store itself, anything under `/memories`, or anything under `/memory_versions` takes `memoryStores.get`. All three roles include it, which means that a Viewer can read a store's memories and their versions.

Writing follows the same pattern. `memoryStores.update` authorizes changing the store with `POST /v1/memory_stores/{memory_store_id}`, and it also authorizes creating, changing, or deleting a single memory. The call `DELETE /v1/memory_stores/{memory_store_id}/memories/{memory_id}` is therefore an update operation. `memoryStores.delete` applies only when the entire store is being removed.

Redaction also belongs to the update permission. To call `POST /v1/memory_stores/{memory_store_id}/memory_versions/{memory_version_id}/redact`, the caller must hold `memoryStores.update`. A principal with the User or Admin role can redact a memory version. A principal with only the Viewer role can read that version but receives an HTTP 403 error when trying to redact it.